A customer-support bot for a broadband provider picks a model per turn, raises effort on hard questions, and rewrites its instructions when a customer moves from billing to repairs. Its developer wants to stop uploading the full chat on each Claude API call.

A message thread does that by sending only new messages after the first call, but it holds part of the request fixed. It therefore clashes with anything that changes a setting mid-conversation: a model router, a top-level change of effort or thinking, or an edit to `system` or `tools`.

This bot has three such behaviors: the router, the effort change if it is made at the top level, and the rewrite of `system`. Before adding `thread`, the developer should list every setting that varies within a conversation and check each one against the thread feature's field rules and unsupported features.